**Q: I've built against plenty of REST APIs, so I assume that changing a session resource in the Claude API beta is a PATCH or PUT request. Correct?**

No, it is a POST. The beta endpoint Update Session Resource uses the POST method on the path of the individual resource:

```
POST /v1/sessions/{session_id}/resources/{resource_id}
```

That path is shared with Get Session Resource (GET) and Delete Session Resource (DELETE). Watch the path when you write your client, because the Sessions Resources API has two POST endpoints. With `/{resource_id}` at the end, POST updates a resource. On the shorter path `/v1/sessions/{session_id}/resources`, POST is Add Session Resource instead.